A warehouse operations bot on the Claude API offers a stock-adjustment tool. When the scanner service behind it disconnects mid-shift, the developer's code deletes that tool from the request so the model stops trying it. Earlier reasoning then fails verification.

Deleting from `tools` changes the conversation record that preserved thinking protects. Its prefix check requires everything before a replayed `thinking` block to be unchanged, and a removed tool is reported as `tool_set_changed`.

To withdraw a tool, leave its definition in the `tools` array and send a `tool_removal` block. The history grows and nothing already sent is edited. The tool handler also needs a path for a withdrawn tool: if the model still calls it, return an ordinary "not available" error.

`tool_removal` depends on mid-conversation `role: "system"` messages, so it is not accepted on models that lack them, such as Claude Sonnet 5.